**When an "allow" from a Claude Code hook must carry tool input**

In Claude Code, a `PermissionRequest` hook approves a tool call by returning `behavior: "allow"` in its `decision` object. Two tools require more than the approval: the decision must also contain `updatedInput`, the allow-only field that supplies the tool's full input object before execution. Hook authors who write automatic approvals should check the tool name for these two cases, which are `AskUserQuestion` and `ExitPlanMode`.